Citations marked `verify` in a SaaS agreement review have a higher risk of fabrication, so a reviewer should check them before the others. That group consists of `[web search — verify]` for web results and `[model knowledge — verify]` for anything recalled from training data. Authorities retrieved through a legal research connector are labeled `[Westlaw]`, `[statute / regulator site]` or with the MCP tool name, while `[user provided]` marks those from house files or the counterparty's draft. These tags go on every cited statute, regulation or case and may never be removed or merged, under the saas-msa-review skill in Anthropic's claude-for-legal repository.